On Henrik's self-hosted setup, a managed-agents session has several threads rendering architectural drawings, and their tool calls queue up behind one another. Occasionally a very long render is also cut off.

Both observations match how the Anthropic Go SDK's self-hosted managed-agents helpers (the session tool runner and the environment worker) work. Calls run one at a time by default. Passing a higher `MaxConcurrentCalls` lets the calls of different session threads run concurrently, and a negative value removes the limit. Before raising it, Henrik must make sure that his tools are safe to call concurrently.

As for the cut-off, an interrupt or the 325 s limit can cancel a call. His tools should therefore honor `ctx`, the `context.Context` that each handler receives, by passing it on to the slow rendering work and stopping when it is cancelled.